Covering an agent's tool definitions and its standing instructions with one cached prefix takes only one breakpoint in the Claude API. A research agent that sends the same tools and the same system prompt on each request can mark the point where the system prompt ends. Since the request renders `tools` ahead of `system`, that point lies after both. The marker is `"cache_control": {"type": "ephemeral"}`, and for this prompt caching pattern it belongs on the last system text block.